**Q: Our team hasn't settled on a frontend framework yet. Which ones have official Zoom Video SDK sample repos, and which branches should we look at?**

The framework-integrations guide in the Zoom plugin for Claude (anthropics/knowledge-work-plugins) lists these official framework samples, all under github.com/zoom. Vanilla JS/TS uses `videosdk-web-sample` on branch `master`. React uses `videosdk-react` on `main`. Vue and Nuxt share `videosdk-vue-nuxt-quickstart` on `main`. Next.js has one repository, `videosdk-nextjs-quickstart`, with two branches: `app-router` for the App Router and `pages-router` for the Pages Router. Of these, `videosdk-web-sample` is the only one the guide lists on `master`.